Cropping a detected table out of a scan requires box corners that lie inside the scan. If Claude returns a corner a few pixels past the boundary of the image the Claude API processed, a plain rescale carries that overshoot onto the original and lands outside it. The safeguard is to restrict x to the resized width and y to the resized height first, and rescale second. That restriction is called clamping.